`chatway-smart-routing` is a skill included in WooCommerce Customer Support by Chatway, a plugin in the Claude marketplace. It identifies Chatway conversations that require human assistance and routes them to the right support agents. Its description lists four uses for it: support escalations, live chat handoffs, ticket assignment and helpdesk routing.